**New to Claude's reporting APIs. Which one groups spend by a label we assign, and can any account use it?**

The label is called a tag, a cost code being one example, and the API is the Usage and Cost Analytics API. On December 16, 2026, it gained a breakdown of usage and cost by tag. The breakdown reached across projects and also the chats and sessions outside them, so activity that belonged to no project could be reported too.

It wasn't open to every account. The feature was in beta and limited to eligible Claude Enterprise organizations.